**Partial subagent output marked as stopped by auto mode**

In Claude Code, Claude can get back unfinished work from a subagent along with a note saying auto mode stopped that subagent. The output produced so far is handed over, but the task is incomplete. This happens when the server repeatedly failed to return a safety verdict for the subagent's responses. It is the subagent form of the auto mode stop that otherwise appears as `Auto mode is unavailable — the server returned no safety verdict...`.